**All I get is "workspace settings failed to update" when saving my EFS storage choices. No checks listed. Any ideas?**

Confirm that your Amazon S3 bucket is still the selection under both **Sealed Safety Data storage** and **Safety Case and Transcript storage**, and then save again. For Enterprise Frontier Safeguards (EFS), which is in beta, that is the step for two errors: the one you saw, which reports only that workspace settings failed to update, and one stating that Anthropic can't check the bucket's setup. If the retry in the Claude Console brings back the error, get in touch with your Anthropic account team.